**Q:** We set `sshClientPath` to a `%LOCALAPPDATA%\` path for a per-user copy of Git for Windows. One user's SSH remote session in Claude Desktop fails, and under View details the `ssh:` line shows an ordinary full path with no `%LOCALAPPDATA%` in it. I assumed that means the policy value was rejected. Is that right?

**A:** No, a rejected value looks different: the `ssh:` line would still show `%LOCALAPPDATA%`. When the line on the card "Ask your IT team to fix the configured SSH program" shows a path without the variable, the user has no `.exe` file at that path. Check that the OpenSSH client is installed there for that user. If the path is in another account's folder, the tool that wrote the value expanded the variable. Read a `Claude needs:` line first if the card has one.